**Q: Which levels can show up as the origin of the on/off switch or the environment for a Claude Tag Slack workspace in Terraform?**

Six. The Anthropic Terraform provider's `anthropic_beta_claude_tag_slack_workspace` data source reports origins in its `sources` block. `sources.enabled` names the settings level behind `enabled`, which is whether Claude is on. `sources.environment_id` does the same for `environment_id`, the environment that Claude's sessions run in or a self-hosted runner pool. Both carry the same six read-only members:

- `default`
- `slack_channel`
- `slack_default`
- `slack_grid_channel`
- `slack_parent_channel`
- `slack_workspace`

For each of these two settings, the nearest settings level that sets the value decides it.